**Doesn't `helm uninstall` wipe everything a chart created? I'm about to reinstall my Claude Platform MCP tunnel after a failed setup and planned to run only that.**

It won't be enough here. The setup component for MCP tunnels (a research preview feature on Claude Platform) is a pre-install hook Job named `mcp-tunnel-setup`, and Helm doesn't manage hook resources. A failed Job stays in the `mcp-tunnel` namespace until you remove it. Run both commands, in this order, before retrying:

```bash
helm uninstall mcp-tunnel -n mcp-tunnel
kubectl -n mcp-tunnel delete job mcp-tunnel-setup
```

If you haven't yet found the reason for the failure, look at `kubectl logs job/mcp-tunnel-setup -n mcp-tunnel` first.